Step 7, "Hand off", is the final step of receive mode in the `/ip-legal:cease-desist` skill, part of the ip-legal plugin in Anthropic's claude-for-legal repository. Receive mode triages a cease-and-desist letter that someone else sent and produces a triage memo with options and a recommendation:

```
/ip-legal:cease-desist --receive ~/Downloads/incoming-cd-acme.pdf
```

Step 7 then routes the matter according to two inputs: the recommendation in that memo and the user's confirmation. Its routes cover responding firmly, negotiating, pre-empting or filing to cancel, creating a matter, and complying or ignoring.